**Porting refusal takeover code from one cloud to another**

Moving an application between clouds raises the question of whether a second model can still take over a refused Claude turn. It can, in beta, on Microsoft Foundry, Claude Platform on AWS, the Claude API, and Claude Models on Google Cloud in both Google-managed and Anthropic-managed forms. Amazon Bedrock also qualifies, with limits: AWS GovCloud is excluded, and bedrock-runtime callers must use InvokeModel because Converse isn't supported. The feature behind this takeover is Resumable Messages.